Three agents on Claude Managed Agents (beta) illustrate three setups. One answers product questions individually with no fan-out, and like any simple or single-step agent it needs neither a roster of delegates nor dynamic workflows. Another also takes one question at a time but splits the reading among copies of itself; it gets a roster with workflows disabled. The last leads a requested team of specialists and gets `workflows: {"type": "enabled"}` on the `multiagent_20261001` type (not on Amazon Bedrock), except when the user refused workflows or asked for low cost.